**How to find which personal data description applies to an Anthropic Interviewer interview**

Anthropic Interviewer, the Claude-powered research survey tool that interviews Anthropic's users, processes personal data. Anthropic does not cover every interview with a single description. It describes the processing separately for two periods, and the date on which an interview was completed decides which description is relevant.

1. **Confirm the product.** Anthropic Interviewer runs on Claude Free, Pro and Max. Commercial products such as Claude for Work and the Anthropic API do not currently have it, so the question arises for people on those three plans.

2. **Establish the completion date.** Both periods are defined by when the interview was completed.

3. **Match the date to a period.**
   - For an interview completed after March 23, 2026, the relevant description is the one about the personal data that Anthropic Interviewer processes.
   - For an interview completed in December 2025, the relevant description is the one about the personal data that Anthropic Interviewer may have processed.

The wording differs between the two. The later period is stated in the present tense, "processes", while the December 2025 period is stated as "may have processed".

Suppose a Claude Max subscriber finished one interview in December 2025 and a second one in April 2026. The first interview falls under the December 2025 description. The second was completed after March 23, 2026, so it falls under the description for that later period. This person needs both descriptions, one for each interview.